One AWS region, and only one, is tied to each workspace on Claude Platform on AWS. Creation happens in the AWS Console, and it comes after you finish setting up the account. Later, when an application needs to know which workspace to use, open **Workspaces** in either console: the Claude Console lists it, and so does the Claude Platform on AWS service page in the AWS Console. The value to copy is the workspace ID.